Yuki manages IT for a property agency whose staff reach Microsoft Foundry from Outlook and Excel with one shared API key. She wants everyone on personal work logins, and her first instinct is to rotate the key right away.

That step comes last. To move existing users of the Claude add-in for Microsoft 365 to keyless Foundry sign-in, where each person uses their own Microsoft Entra ID token, she works in this order:

1. Deploy the updated manifest and wait until it reaches those users.
2. Ask them to log out and sign in again. Logging out deletes saved Claude for Outlook conversations and writing style, so she tells them that first.
3. Regenerate the key in Azure Portal, under Keys and Endpoint, so that a stored copy no longer works.

Until a user logs out, the add-in keeps sending the stored key.